An office leasing coordinator compares sublease summaries side by side, but each one covers different topics, and a missing parking line leaves her guessing whether the contract was silent or the summary skipped it.

The Claude Cookbook guide "Summarization with Claude" fixes the structure in its index-summary prompt, sent to `claude-sonnet-5-5`. The prompt lists six aspects: parties involved, property details, term and rent, responsibilities, consent and notices, and special provisions such as furniture, parking and subletting restrictions. It asks for bullet points nested inside an XML header for each section and shows a sample:

```
<parties involved>
- Sublessor: [Name]
// Add more details as needed
</parties involved>
```

It also includes the instruction: "If any information is not explicitly stated in the document, note it as "Not specified"." In the guide, this summary sees only the opening slice `content[:2000]`, so terms that appear later in a contract are outside it.